A sports-analytics firm has a demo in an hour, and claude.ai is supposed to query its internal match-data MCP server. The engineer ran the cosign signature and provenance checks on the release, and only two of the three artifacts were reported as verified. Shipping anyway looks tempting.

For a Claude Enterprise MCP tunnel, a partial pass is a failure. The Helm chart, the `tunnel-gateway` image, and the `tunnel-client` image must all pass verification with cosign 3 or later. With fewer than three, the release must not be deployed, and the engineer should look up the fix in the troubleshooting entry for failed verification.

Once all three pass, she deploys by those exact digests. If the firm pulls from a private registry, she copies the verified release to it.